**Q: I run HR and I'm not a lawyer. Is there even an option for me when setting up the litigation-legal plugin?**

There is. Part 0, the opening part of the plugin's cold-start interview (anthropics/claude-for-legal), asks who will use the plugin day to day and offers three answers:

1. **Lawyer or legal professional**: an attorney, paralegal, or legal ops working under attorney oversight.
2. **Non-lawyer with attorney access**: a founder, business lead, contracts manager, HR or procurement person who has an in-house or outside attorney to consult.
3. **Non-lawyer without regular attorney access**: someone handling the matter alone.

If you have an attorney you can consult, the second option names your role. Otherwise the third applies.